SDK vulnerability disclosure is one of the discussion topics on the agenda of the Model Context Protocol (MCP) Security Interest Group. Its status is "In progress", and its champions are the group's facilitators, Den Delimarsky and Paul Carleton of Anthropic. Among the topics currently listed, it is the only one with that status and the only one with a champion named.